To see who used Claude Code in a Claude Console organization, what each person's estimated API costs came to, and how many lines their accepted edits involved, read the **Members**, **Spend**, and **Lines accepted** columns. OAuth users appear under an email address and API key users under the key's name, provided they reported usage during the period. That period is the last 30 days unless another range is picked at the top of the dashboard. These columns make up the team insights table, and actual costs are on the Cost page.